Tomás maintains a Claude prompt that writes meal plans for athletes. He wants to show Claude a model answer, but he is not a dietitian, and composing a perfect plan from scratch has stalled him for a week. Meanwhile he regularly runs prompt evaluations that score each output and produce an HTML report.

That report is a good source of examples for one-shot or multi-shot prompting, where sample input/output pairs in the prompt guide Claude's responses. The highest-scoring outputs make excellent examples. Tomás opens the HTML report, finds a response that scored well (ideally a 10, or the highest score he has), and copies both its input and its output into his prompt:

```
Here is a example input with an ideal response
<sample_input>
[input of the top-scoring response]
</sample_input>
<ideal_output>
[output of the top-scoring response]
</ideal_output>
```